**Q: Quick one: do a Community connector's tools get limited in Claude compared with a Verified connector's?**

They don't. An MCP connector's tools run the same way under either label. Community and Verified are a quality signal shown to users of the Claude connector directory: Community is the default after Anthropic's automatic policy scan, and Verified involves a slower review with a functional test of each tool. There is one exception to know about, and it concerns MCP Apps. For a directory connector, an MCP App's embedded websites and entry points are available only under a Verified listing.